**Q: A teammate configured Enterprise Frontier Safeguards for us on Claude Platform on AWS and then went on leave. How do I double-check that Safety Cases are pointed at the right bucket?**

Go to the Workspaces page in the Claude Console and select the workspace. Under **Data retention**, find **Cases, transcripts**. It should name the same bucket that was chosen under **Safety Case and Transcript storage**, the setting that decides where Anthropic sends Transcripts and Safety Cases for your team to read.

Should the entry be missing, or should it name a different bucket, get in touch with your Anthropic account team and keep real traffic away from the workspace until you have. The text **Not copied to your storage** is a separate case that you can fix yourself on the Data retention page. The feature is in beta.